A pagination session in the Claude Code Analytics API is the series of requests that steps through one result set by cursor. Each session maintains a consistent data boundary, and the cursor records where the last record sat. Together these keep paging stable while fresh usage data comes in, so records are neither missed nor returned twice. This cursor-based design exists so that the Admin API endpoint `/v1/organizations/usage_report/claude_code` can serve organizations with large numbers of users.